**Q: Is there a signup or dashboard for Anthropic's shopping agent? I want to try it on my laptop before pitching it internally.**

Claude for commerce is code that you clone, not something you sign up for. It is Anthropic's open-source blueprint for two agents: a shopping agent that customers use inside your app, and a merchant agent for the people running the store. Get it from GitHub:

```bash
git clone https://github.com/anthropics/commerce-agents
```

Both agents can be run locally from that clone, and the repository holds the setup instructions and safety documentation alongside the code. When you pitch it, describe it accurately: the blueprint is a reference implementation to fork and adapt, not a supported product or hosted service.